**Q: I'm good at prompting. Do Claude skills improve the output, or do they only save typing?**

They can improve it. A skill is a saved package of expertise that Claude loads when the task matches, and it can hold complete reference libraries, validation frameworks, quality standards and proven methodologies together. That built-in expertise produces higher-quality results that would be difficult to reach through prompting alone.

Getting the same result by prompting would take extensive explanation and several rounds of back-and-forth. With a skill, Claude has the material and standards from the start. Skills are available on Free, Pro, Max, Ultra, Team and Enterprise plans, with Code execution and file creation turned on.